"Portland is down 22%, the only location below last year" tells an owner more than "results were mixed," because it names the outlier. The example illustrates one of the writing rules that all reporting skills in Anthropic's Small Business plugin follow. The others put the figure ahead of the wording, attach a comparison to each figure so that none appears without a baseline, and cap the chat summary at three findings while the remaining detail goes to the workbook. The report-builder skill applies these rules to the summary Claude writes for each report.